**Will last month's attestations show up eventually?**

*Hey! The Compliance API was off for a few weeks while admins kept updating attestations. It's back on now. How long until the gap fills in?*

It won't fill in. The Activity Feed never adds Security posture activities later for changes made while the Compliance API was off. The same holds for changes from before the feed began recording these activities for your organization.

Even during normal recording, the feed can, rarely, miss a change of any kind. So don't read the absence of an `org_security_control_attestation_updated` activity as evidence that nothing changed. To see where controls stand today, query the Security posture results endpoint.